**Rename reference: search-and-replace list for Claude PHP, Ruby, and C# SDKs**

Use this table when moving to Claude API version `2026-10-21` with the PHP SDK, Ruby SDK v2, or C# SDK v13.

| SDK | Old name | New name |
| --- | --- | --- |
| PHP | `MessageParam\Content` | `MessageContentParam` |
| PHP | `BetaMessageParam\Content` | `BetaMessageContentParam` |
| PHP (PHPStan type) | `ContentShape` | `MessageContentParamShape` |
| PHP | `BetaMessageParam\ClearAt` | `BetaSystemMessageParam\ClearAt` |
| Ruby | `MessageParam::Content` | `MessageContentParam` |
| Ruby | `BetaMessageParam::Content` | `BetaMessageContentParam` |
| Ruby | `BetaMessageParam::ClearAt` | `BetaSystemMessageParam::ClearAt` |
| C# | `BetaManagedAgentsBashToolConfigParamsType` | `Anthropic.Models.Beta.Agents.Type` |
| C# | `BetaPackagesType` | `Anthropic.Models.Beta.Environments.Type` |

A blind replacement misses several cases.

In Ruby, the content of a system message uses `SystemMessageParam::Content` or `BetaSystemMessageParam::Content` instead of the table's entry. Look for `Beta` names under `Anthropic::Beta` and the others under `Anthropic`. The `Role` enum modules need no edit.

The `ClearAt` move reflects a change in behavior. In both languages the two system-only fields exist on `BetaSystemMessageParam` and nowhere else. PHP's `BetaMessageParam::with()` discards `clearAt` and `outputConfig` for a user or assistant message. Ruby raises `NoMethodError` when `clear_at` or `output_config` is called on those roles, where it once returned `nil`.

The C# rows are enums with a single member that belong to optional properties. Optional properties, such as `BetaManagedAgentsGlobToolConfigParams.Type`, keep their enum in v13, and two of those enums, the ones listed, have a new name.